**Partial cut or full sweep?**

The shape of your message history decides how much thinking to delete when `claude-opus-5-6` rejects a block as bound to a different conversation. With `role: "system"` messages present, or two messages of one role back to back, strip out all `thinking` and `redacted_thinking` blocks. Otherwise start at the block the Claude API names and remove it along with those two block types after it; leave any behind and the next invalid one gets named. Other content stays, the request goes out again, and the deleted blocks stay out permanently. This is the by-hand fix.